**Q: I'm new to evals and my prompt generates code snippets. Should I start by writing the scoring function?**

Start one step earlier. Before implementing any grader (the component that scores a model's output), define clear evaluation criteria, which answer the question "How will we know if our prompt is producing good outputs?" For a code generation prompt, Claude Academy's course on Claude with Google Cloud's Vertex AI offers three example criteria:

- **Format:** the response should return only Python, JSON or regex, without explanation.
- **Valid Syntax:** the code that it produces should have valid syntax.
- **Task Following:** the response should directly address the user's task with accurate code.

With criteria like these written down, you can choose a suitable grader for each one.